**`PreToolUse` prompt hooks returning `ok: false`**

A Claude Code prompt hook on `PreToolUse` denies the tool call when the evaluating model returns `ok: false`. By default the turn then ends, and the deny reason shows in the chat as a warning line. With `continueOnBlock: true`, Claude instead receives the reason as the tool error, so it can adjust and continue. That mode is equivalent to a command hook's `permissionDecision: "deny"`.

```json
{
  "hooks": {
    "PreToolUse": [
      {
        "hooks": [
          {
            "type": "prompt",
            "prompt": "Block any Bash command that reads .env files",
            "continueOnBlock": true
          }
        ]
      }
    ]
  }
}
```